Mateo's product has two modes: reviewers get one set of tool servers and permission checks, and authors get another. He planned to keep a single idle Claude Code process and choose the mode when a user shows up.

A single process won't cover both. He uses `prewarm()`, the alpha function in TypeScript Agent SDK v0.3.282 or later that starts a spare process, and `claim()`, which binds the spare to a session. A claim can't change options such as `mcpServers`, `hooks`, `canUseTool`, `settingSources`, and `plugins`. They keep the values given to `prewarm()`.

When sessions need different values, keep a separate spare for each set:

```typescript
const reviewerSpare = await prewarm({ options: reviewerOptions });
const authorSpare = await prewarm({ options: authorOptions });
```

Both variables are `Options` objects that Mateo defines. He claims whichever spare matches the user. Each one uses roughly 230 to 260 MB of memory while waiting.